A screenwriting assistant sees an odd pattern. Its first request fell to a backup model, and for two hours since, every turn has come from that backup, with no stored conversation to build on.

The likely cause is sticky routing, part of server-side fallback on the Claude API. It starts when a create request for a message thread, or a request without `thread`, falls back. Message threads are the beta feature (header `message-threads-2026-08-12`) that keeps a conversation on the server.

For about an hour afterward, later create requests for the same conversation that include `fallbacks` might go directly to the fallback model, without trying the requested one. None of those turns is stored, and every answered one restarts the hour, which explains how the pattern can outlast 60 minutes. To get a stored thread at once, create one with `model` set to the fallback model and `fallbacks` left out.